Disconnecting the MCP Inspector from a server sometimes produces no HTTP `DELETE` at all, and the disconnect happens only on the client's side. That is expected when the connection has no session id, because the client SDK then has nothing to tear down on the server. This sessionless, per-request model describes the modern era of the Model Context Protocol, revision 2026-07-28. Session teardown by `DELETE` is legacy Streamable HTTP behavior from before that revision.